Kenji, an administrator at a game studio, is writing a Rust script to cap what his organization spends with Anthropic. He typed `.create(...)` out of habit, then `.update(...)`, and the compiler rejected both.

Neither method exists on the spend limits resource of the Anthropic Rust SDK. A spend limit is written with `set` on the beta resource `client.beta().organization().spend_limits()`:

```rust
// params: SpendLimitSetParams
client.beta().organization().spend_limits().set(params).await
```

This takes `SpendLimitSetParams`, sends `POST /v1/organizations/spend_limits`, and returns a `BetaSpendLimit` when awaited. The path carries no limit ID. The complete method list for `spend_limits()` is `retrieve`, `list`, `delete` and `set`, so Kenji should replace his `create` and `update` attempts with `set`.